An operations engineer edits his sandbox rules late in the day and leaves a typo in the JSON. The next run refuses to start, and he asks why the tool doesn't carry on with its standard restrictions.

Anthropic's Sandbox Runtime (srt) treats this as an error on purpose. If the settings file at `~/.srt-settings.json` exists but is empty, cannot be read or does not validate, `srt` says so and exits. It uses its built-in defaults only when no file is there.

The reasoning is that the defaults are a different config rather than a weaker one. Falling back would drop the file's `denyRead`, `allowRead` and credential rules along with everything else it said, and the defaults leave reads unrestricted. A file named with `--settings` gets the same treatment and must also exist. The engineer has to correct the file so that it validates, then run the command again.